# Migration memo: taking refusal fallbacks to a provider without server-side support

**Scope.** Our Ruby service calls Claude Fable 5.2 (`claude-fable-5-2`) through the Anthropic Ruby SDK. It uses refusal fallbacks, which retry a refused request on another model. The provider we are adding has no server-side support for them, so the SDK has to do the retrying there.

**Today.** Each beta messages call carries the beta header `server-side-fallback-2026-07-01` together with `fallbacks: [{model: "claude-opus-4-8"}]`. That pair is the server-side mechanism, and it stays in place wherever the provider supports it.

**Changes for the new provider.**

1. Leave the `fallbacks` parameter out of the request. The SDK-side mechanism replaces it.
2. Install `Anthropic::BetaRefusalFallbackMiddleware` through the `middleware:` argument at the moment the client is created.
3. Name the fallback model by that provider's own model ID.
4. Create one `Anthropic::BetaFallbackState.new` for each conversation.
5. Pass that state in `request_options:` on every `client.beta.messages` call that belongs to the conversation.

```ruby
# passed as middleware: when the client is created
middleware = [
  Anthropic::BetaRefusalFallbackMiddleware.new([{model: provider_fallback_model_id}])
]

state = Anthropic::BetaFallbackState.new   # one per conversation

reply = client.beta.messages.create(
  model: provider_model_id,
  max_tokens: 16000,
  messages: history,
  request_options: {fallback_state: state}
)
```

Here `provider_model_id` and `provider_fallback_model_id` are our own variables that hold the provider's IDs.

**Review points.** Confirm that the state object is built once per conversation, and neither once per turn nor once for the whole process. Confirm also that no request to the new provider still contains `fallbacks`.